`MMS200MI_GetItmPrice` is an Infor M3 transaction that the Claude for Manufacturing plugin does not call, and the consequence is that standard cost is not available from M3. The plugin's fallback has an order: first the last purchase price from `PPS200MI_LstLine`, then an export or a supplied cost. The figure used is labelled with where it came from, and it is never zero.